A graduate student has cloned Sierra's tool-use benchmark, tau2-bench, on a laptop running Python 3.13. The install finished, yet every run stops at once with a complaint about a missing module.

The τ-bench setup guide (`TAU_BENCH_SETUP.md`) for Anthropic's "Picking the Right Model" workshop explains the crash. Python 3.13 removed `audioop` from the standard library, and tau2's base install still imports it. Until a backport supplies the module, every `tau2 run` fails with `ModuleNotFoundError: No module named 'audioop'`. The fix is one extra install after `pip install -e .`:

```bash
pip install audioop-lts
```

This step applies only when the active interpreter is 3.13. A classmate on Python 3.12 does not need the backport, and the guide prefers 3.12 when it is available.